Humans and agents can both run queries against a governed, collaborative foundation of logic and context about an organization's data, and both can build on top of it. That arrangement is how one product in the Claude Marketplace says it delivers data answers that are reliable and consistent. The product making this claim is Omni Analytics, an AI analytics platform powered by Claude.